The Active sessions section in Claude lists the devices and browsers where an account is logged in. Reaching it takes three steps:

1. Click the profile icon in the bottom-left corner.
2. Go to Settings > Account.
3. Scroll down to Active sessions.

In the updated Settings layout, this section is titled "Where you're logged in."